**Q: Witty taglines or plain descriptions: which does the frontend-design skill prefer?**

Plain descriptions. The frontend-design skill in Anthropic's claude-plugins-official repository says interface copy should describe what something is or does in plain terms, and it sets that against selling the thing.

On cleverness it is unqualified: "Being specific and legible to new users is always better than being clever." The readers it names are new users, so the test for a line of copy is whether someone unfamiliar with the product can understand it. When a playful label and a specific one compete for the same spot in an interface, this guidance has Claude pick the specific one.